**Code review: restructuring a document-processing Agent Skill**

*Comment 1, on the length of `SKILL.md`.* This main instruction file currently inlines the form guide, the API reference and all the examples. Consider the high-level guide with references pattern: keep the YAML frontmatter and a brief quick start, and move the rest into linked files.

```markdown
## Advanced features

**Form filling**: See [FORMS.md](FORMS.md) for complete guide
**API reference**: See [REFERENCE.md](REFERENCE.md) for all methods
**Examples**: See [EXAMPLES.md](EXAMPLES.md) for common patterns
```

Claude will load each of these only when the task requires it.

*Comment 2, on the link chain.* `SKILL.md` points to `advanced.md`, which points to `details.md`. Files reached through a second hop might get only a preview, for instance with `head -100`, leaving Claude with incomplete information. Please remove the nesting.

*Comment 3, on "fill the form and check it".* That single sentence hides a complex operation. Break it into sequential steps, since clear steps prevent Claude from skipping critical validation, and spell out each command:

```markdown
1. Run: `python scripts/analyze_form.py input.pdf` (saves fields to `fields.json`)
2. Edit `fields.json` to add values for each field.
3. Run: `python scripts/validate_fields.py fields.json` and fix any errors before continuing.
4. Run: `python scripts/fill_form.py input.pdf fields.json output.pdf`
5. Run: `python scripts/verify_output.py output.pdf`
```

*Comment 4, on the DOCX editing notes.* The conditional details pattern fits here. Leave the basic case inline and link the advanced ones:

```markdown
For simple edits, modify the XML directly.

**For tracked changes**: See [REDLINING.md](REDLINING.md)
**For OOXML details**: See [OOXML.md](OOXML.md)
```

Those two files get read only if the user needs tracked changes or OOXML specifics.